Between late January and late March, Model Context Protocol maintainers handle two releases at once: the March specification is stabilizing and the September one is in planning. The pattern repeats between late July and late September, with September stabilizing and the following March being planned. In both cases the new cycle's planning starts 2 months ahead of the current release, and release day closes that planning and opens Core Maintainer review for the new cycle. SEP-3398, accepted 2026-10-14, defines this as the two-month overlap of successive cycles.